"Make me some customer profiles" was the whole request a startup founder planned to send Claude, and he wondered what else was worth saying. The better approach is to tell Claude what he wants to understand about his customers, then ask for data-driven personas with journey maps, which trace where people struggle along the way. Claude Academy's example prompt, sent after uploading customer feedback, includes this:

```
Create an interactive artifact where I can explore each persona and see their journey. Show their goals, what frustrates them, and include actual quotes from customers. Make the artifact professionally and elegantly designed, as it will be shared with others.
```

The same prompt tells Claude to "Take time to analyze thoroughly, outline carefully, and validate your work." An artifact here is the interactive piece Claude builds for exploring the personas.